Text that announces to a user what will happen gives Claude no instruction, as this example shows:

```markdown
This command will review your code for security issues.
You'll receive a report with vulnerability details.
```

A directive such as "Review this code for security vulnerabilities including..." does tell Claude what to do. The difference matters in Claude Code slash commands because the command file's content becomes Claude's instructions once a user invokes `/command-name`. Anthropic's command-development skill, in the plugin-dev plugin, marks the announcement as incorrect and states the rule as "Commands are written for agent consumption, not human consumption."